**I copied a sound theme for a Claude Code mod and I'd like to tweak it, but I can't work out what `drone`, `scatter`, `gain`, and `step` do.**

They are fields on a layer, one of the tones or noises that make up a theme sound in the Desktop app's Code tab.

- `drone: true` makes the layer play without a break.
- `scatter` makes the layer play now and then.
- `gain` sets how loud the layer is, from 0 to 1.
- `step` is the number of seconds from one note to the next.

This layer plays three bell notes 0.15 seconds apart:

```javascript
{ wave: 'bell', notes: ['C5', 'E5', 'G5'], step: 0.15, gain: 0.3 }
```

`ThemeSound` in the types for your build gives the other fields and ranges. Theme sound requires Claude Code v2.1.329 or later in the Code tab.